Section 6.4 guidance in the clinical-trial-protocol skill, part of Anthropic's anthropics/healthcare repository, asks Claude to state who performs randomization in a randomized trial: an independent statistician, a central randomization service or the pharmacy. It places randomization after consent and confirmation of eligibility and before the first dose. For code security, randomization codes are sealed and stored securely, with access limited to authorized unblinded personnel.